**Q: What's the "gap inventory" in the Claude Code Migration Kit? Do I have to read the whole thing?**

The gap inventory is one of the three artifacts built in Step 1 of the kit, alongside the rulebook and the dependency map. It comes from `prompts/02` and the template `templates/inventory.tsv`.

It is one flat table listing every site where the target language demands something that the source language let you keep in your head. Ownership, lifetimes, nullability and interface contracts are the examples the kit gives.

Nobody reads it top to bottom. Implementers, the agents that write the translated code, grep it for the entries they need.